**Q: A teammate told me the feature-dev reviewer checks against CLAUDE.md and filters out findings it isn't confident about. True?**

Your teammate is right on both points. The `code-reviewer` agent in Anthropic's Feature Development Plugin reviews code for bugs, quality issues and project conventions, and one of its focus areas is compliance with the project guidelines in CLAUDE.md. It also uses confidence-based filtering: according to the plugin's README, it "only reports high-confidence issues ≥80". The same README separately lists output bands of 75-100 for critical issues and 50-74 for important issues. The agent runs automatically in Phase 6 (Quality Review) of `/feature-dev`, and you can invoke it manually after writing code.